Can a read-only user pull secrets out of a vault on Claude Models on Google Cloud (Anthropic managed)? No: a credential's secret fields are never included in what the service returns. Such a user can still see which credentials a vault contains by calling `GET /v1/vaults/{vault_id}/credentials`, and can fetch a specific one from `GET /v1/vaults/{vault_id}/credentials/{credential_id}`. Both routes are authorized by `vaults.get`, which is part of the predefined Google Cloud IAM role `roles/claude.viewer`.